**How do I hold on to a raw frame from the Zoom Video SDK for Linux so I can process it later, outside the callback?**

Use the SDK's reference counting on the raw data object. First test `data->CanAddRef()`. If it returns true, call `data->AddRef()` before you queue the data for processing, and call `data->Release()` once the processing is finished. The Zoom plugin's video-sdk/linux skill sketches it like this, where `data` is the raw data pointer handed to the callback:

```cpp
// Reference counting for async use
if (data->CanAddRef()) {
    data->AddRef();
    // Queue for processing
    data->Release(); // When done
}
```

The sketch puts the calls side by side, but its comment marks `Release()` as the step for when the work is done.